Tomasz builds a bedtime-story app on the Claude API with the legacy model Claude Haiku 4.5. His long stories often hit the output limit halfway through a sentence, and he plans to write code that trims each one back to the last period before asking for the rest.

With assistant prefill on Claude Haiku 4.5, the broken sentence can stay. Prefill means sending the cut-off reply back as the final assistant message. In a Claude Cookbook notebook published May 8, 2024, the first response ended at "causing the rest of the flock". The second response, read in Python from `message2.content[0].text`, began with "to disperse in a whirlwind of vibrant colors" and went on to finish the story.

Only `claude-haiku-4-5` accepts this technique. Claude Opus 5.5, Claude Sonnet 5.5, Claude Fable 5.1 and Claude Haiku 5.5 answer such a request with a 400.